An organization owner in Claude for Government who enters a 60-minute session idle timeout under a tenant's 30-minute value will see no effect, whereas 15 minutes would work. Levels below the tenant may only make such a limit stricter than the levels above them, and the strictest value is the one applied. If a higher level has locked the setting with **Must use this value**, values beneath that lock are left out altogether. Config settings with this tighten-only behavior are called restrictions.